**The two `GET` endpoints under `/v1/organizations/plugin_marketplaces`**

`GET /v1/organizations/plugin_marketplaces` returns a list of plugin marketplaces, and `GET /v1/organizations/plugin_marketplaces/{marketplace_id}` returns one. Both belong to the Plugins API for Claude Enterprise organizations and both work with the `read:plugins` scope. The Python SDK maps them to `list` and `retrieve`; iterating over the result of `list` pulls in additional pages without extra code.

```python
client = anthropic.Anthropic()

for marketplace in client.organization.plugin_marketplaces.list(owner_type="organization"):
    print(f"{marketplace.id}: {marketplace.name}")

one = client.organization.plugin_marketplaces.retrieve(
    "marketplace_01Lp8uM5qS1yG6tV3aW4kQ7r"
)
```